**Prose instead of structure: plain-text reads in browser use**

Consider a task where Claude must summarize a long documentation page open in your application's browser. What matters is the wording, not the tree of elements, so the useful result is the visible text in plain form, with the main article content prioritized. The Claude API's browser use tool (`browser_toolset_20260801`) provides that through `get_page_text`, a member suited to text-heavy pages such as articles and docs. By contrast, `read_page` returns the accessibility tree with reference tags. Page text comes from the open web and may contain prompt injections, so handle it as untrusted.